**Shaping a Claude Tag routine**

A routine in Claude Tag, meaning work Claude repeats on a schedule, is shaped through its first post. Treat that post as a draft and reply in its thread with what you want different. Claude reads the feedback, learns from it, and applies it to every run that follows. A little shaping early keeps the routine useful and worth reading, so it does not become one more message that the channel scrolls past.